**Host requirements for memory stores in self-hosted Managed Agents**

Linux and macOS are the only operating systems on which a self-hosted Claude Managed Agents worker supports memory stores, since a POSIX host is required. The filesystem should preferably be case-sensitive. One setup step comes before launching `EnvironmentWorker`, the Python, TypeScript or Go SDK worker: create the directory that will hold the stores and hand it to your user account.

```bash
sudo mkdir -p /mnt/memory && sudo chown "$USER" /mnt/memory
```

The directory that this command prepares is `/mnt/memory`.